Before his colleagues connect the company's equity platform to Claude, an IT administrator wants an inventory of the operations the connection exposes. The platform is Carta, and its listing on the Claude marketplace (claude.com/marketplace/plugins/carta) has a "Tools" heading that names nine tools:

```
welcome
discover
fetch
list_contexts
set_context
list_accounts
get_current_user
cap_table_chart
cap_table_healthcheck
```

He copies the names exactly into his inventory. Two of them, `cap_table_chart` and `cap_table_healthcheck`, refer by name to the cap table, the record of who owns a company's equity. The listing gives the tool names only, with no individual descriptions or parameters. It explains the integration as a whole instead, saying that it brings cap table and investor data into an AI workflow for cap table customers and investors, and answers questions about legal work for Carta Law clients.